An elevator maintenance company's founder likes to begin each cold call with a reason for ringing today. Some companies on his list have recent news and others have none, and he wants the list to tell him truthfully which is which.

Two kinds of entry are acceptable in a prospect's "Why now" field under the lead-finder skill in Anthropic's Small Business plugin. The first is a specific event with its source:

```
Why now: Filed a permit for a 7th building on Mar 14 (county records)
```

The second is an honest statement that nothing turned up:

```
Why now: No specific trigger found — strong fit, cold approach
```

The skill states the rule this way: "A row with no signal is fine. A row with a fictional one is not." Owners open calls with the signal, so a wrong one ends the call immediately.